An attendee can reply to an open question in the hours between a morning briefing and the meeting itself, which leaves the briefing out of date on that point. For this reason, the user should check the underlying email or thread before bringing an open item up. The prep notes that Claude Tag posts in a direct message cite that email or thread, so the user knows which one to open.